A Connector Request Block, which stops an organization's members from asking for one directory connector in claude.ai, can be set in three ways. The Set Connector Request Block endpoint sets it directly. Denying a Connector Request with `block` also sets it. An owner who declines the connector with a block in claude.ai sets it as well. The block does not expire. The Connectors API behind these objects is in beta and limited to Claude Enterprise organizations.